**Q: I set a calendar reminder for a week before my tunnel's CA expires. Good enough? It's a Claude Enterprise MCP tunnel using the "Your own CA" option.**

A week is too late. A certificate authority (CA) created for the "Your own CA" option must be replaced more than 90 days before it expires.

The CA lasts 5 years. That lifetime comes from the `-days 1825` flag in the `openssl req -x509` command that creates it. Count 1825 days from the day that you generated the CA to get the expiry date, and move the reminder far enough ahead that the replacement happens with more than 90 days still left.